Claude Managed Agents charges session tokens from the ordinary model price table, with prompt caching multipliers applied exactly as they are elsewhere on the Claude API. The cost of a cache read depends on the model: $0.20 per million tokens on Claude Opus 5.6, $0.50 on Claude Opus 5, and $0.10 on Claude Sonnet 5.6. A web search triggered inside a session is billed at the standard $10 USD per 1,000 searches.